**Q: Is there a way to find out why a commit was made if Claude Code wrote it? I keep seeing changes with no explanation.**

The Diversion plugin, listed in the Claude marketplace, is built for that purpose. It links Claude Code conversations to commits, both in Diversion and in Git repositories that are synced to Diversion. With that link in place, you can ask why a change was made, and the answer can draw on the conversation that is tied to the commit.

Two conditions apply before it will be useful. The plugin requires dv. Session recording in the Diversion plugin is also off by default, so you have to turn it on yourself.